**Skill approval in Claude Code 2.1.19**

Claude Code 2.1.19 changed how approval works for one group of skills. A skill that has no additional permissions and no hooks became allowed without requiring approval. The change was stated for skills meeting that condition, so whether a skill carries extra permissions or hooks is what determines if the 2.1.19 rule covers it.